**Q: For months I've linked subagent output to task events in the TypeScript Agent SDK by comparing `parent_tool_use_id` with `tool_use_id`. It breaks after a subagent resumes. Why?**

The two IDs stop pointing at the same tool call. When a tool call resumes the subagent, the task events carry the `tool_use_id` of that resuming call. The subagent's messages keep the `parent_tool_use_id` of the tool call that first started it, so the pair no longer matches.

Match on `agent_id` instead. This `SDKAssistantMessage` field, which requires Agent SDK v0.3.292 or later, equals the `task_id` on the subagent's task events and is unchanged by a resume.

```typescript
function belongsToTask(msg: SDKAssistantMessage, taskId: string) {
  return msg.agent_id === taskId;
}
```